Authenticating to the Claude API with a key, as an alternative to signing in through the `ant` CLI, takes two steps. First you create an API key. Then you place it in an environment variable for the shell session you are working in, where the CLI and the Anthropic SDK pick it up on their own. The variable they look for is named `ANTHROPIC_API_KEY`:

```bash
export ANTHROPIC_API_KEY="sk-ant-..."
```